To hear about users joining, users leaving or connection changes in a Zoom Meeting SDK Web app built on Component View, the names `'onUserJoin'`, `'onUserLeave'` and `'onMeetingStatus'` will not work, and callbacks registered under them stay silent. The Zoom plugin's common-issues guide in anthropics/knowledge-work-plugins maps them to `'user-added'`, `'user-removed'` and `'connection-change'` respectively, each passed to the Component View's `client.on()` method.

```javascript
client.on('user-added', callback);
client.on('user-removed', callback);
client.on('connection-change', callback);
```